**Q: How do I get rid of a smart report in Claude? I expected to delete it in one click, but I ended up archiving it.**

Archiving is the first half of the process. On Claude Enterprise, a smart report is archived first and then deleted:

1. Go to Analytics > Smart reports.
2. Open the report's three-dot menu and select "Archive."
3. Toggle on "Show archived" at the top of the page.
4. Open the report's three-dot menu again and select "Delete."
5. Click "Delete report."

Since yours is already archived, start at step 3 by turning on "Show archived," then finish with "Delete" and "Delete report." Admins can delete any smart report.